# Decision guide: where a self-hosted Claude Managed Agents server keeps vault credentials

A self-hosted Claude Managed Agents server can hold vault credentials in its database or in an external secret manager. The choice is made with `secret_store.type` (`CMA_SECRET_STORE__TYPE`), which has no default.

**Do you want an external manager?** If not, leave `secret_store.type` unset and the credentials remain in the database.

**If so, which one?** Choosing any type makes `secret_store.prefix` (`CMA_SECRET_STORE__PREFIX`) required. The prefix begins the name of every secret that the server creates, and its final character depends on the store. Each store also needs something of its own.

| `secret_store.type` | Prefix ends with | Also required |
| --- | --- | --- |
| `aws_secrets_manager` | `/` | `secret_store.region`, the AWS Region holding the secrets |
| `gcp_secret_manager` | `-` or `_` | `secret_store.project`, the Google Cloud project ID |
| `azure_key_vault` | `-` | `secret_store.vault_url`, the key vault's URL |
| `hashicorp_vault` | `/` | `secret_store.address` and one login method |

The region, project and vault URL settings each apply only to their own store. An Azure configuration, for example, looks like this:

```yaml
secret_store:
  type: azure_key_vault
  prefix: cma-
  vault_url: https://my-vault.vault.azure.net
```

A prefix such as `cma/`, valid for AWS, does not fit Azure or Google Cloud. A prefix ending in `-` fits both of those but not AWS or HashiCorp Vault.

**With HashiCorp Vault, how does the server log in?** Pick exactly one of `token_file`, `kubernetes` and `approle`. Choose `token_file` when a separate process, Vault Agent for instance, keeps a current Vault token in a file, and put that file's path in `secret_store.token_file`. The `kubernetes` method presents a service account token, and the `approle` method uses a role ID with a file holding the role's `secret_id`.